**One member, one course: how the Claude API represents Claude Academy progress**

Progress in Claude Academy is represented in the Claude API one member and one course at a time. The item that shows how a particular member of an organization is progressing in a particular course is called an Academy Enrollment. To retrieve these items for an organization's members, a developer calls `GET /v1/organizations/academy/enrollments`, the organization endpoint titled List Academy Enrollments.